**Q: I'm torn on supervision style for our clinic. I gather it's normal to pick one now and switch after a term?**

Yes. According to the cold-start-interview skill in Anthropic's claude-for-legal legal-clinic plugin, many clinics start with one style and shift after the first semester. The choices are a formal review queue, configurable flags or lighter-touch. The skill counts supervision style among the three things clinics most commonly tweak later. The other two are practice areas, when the clinic takes on a new one, and jurisdiction or local rules, when a matter lands in an unusual court. It adds that when `/ramp` (student onboarding) misses something or `/draft` uses the wrong caption format, the fix is usually in the clinic's configuration file, `CLAUDE.md`.